Limiting a system instruction to a turn is a beta capability that Microsoft Foundry, Vertex AI, Amazon Bedrock, Claude Platform on AWS and the Claude API all offer. It works on the same models as mid-conversation system messages (Claude Sonnet 5 is not among them) and needs `mid-conversation-system-clear-at-2026-08-21`, which Vertex AI and Bedrock callers pass as a beta. Such a message is a turn-scoped system message, written with `clear_at`.